A software engineer at a defense contractor is asked by his manager which kinds of military-related work the company could bring to Claude on Google's cloud. Anthropic's announcement of April 2, 2025 sets the boundary: defense contractors and agencies can use Claude on Google Cloud's Vertex AI within environments authorized up to DoD Impact Level 2 (IL2), a Department of Defense level, when working with non-controlled unclassified information. Anthropic said this enables a broader range of defense use cases. More sensitive Department of Defense workloads were tied to IL5 compatibility, which Anthropic described as a future step. For IL2 work, the engineer configures Google Cloud's Assured Workloads for IL2 and builds with the Vertex AI API endpoints.